An IT operations lead at a mid-sized firm is asked each quarter how much the company actually uses its video meetings, and she is tired of guessing. The partner-built Zoom plugin in Anthropic's knowledge-work-plugins repository on GitHub has a use case written for this job. It is titled "Usage Reporting & Analytics" and sits among the use cases of the plugin's `general` skill. The guide covers calling Zoom's reporting APIs to follow meeting usage and participant statistics, and to produce analytics for billing, compliance or business intelligence. Its opening line promises "meeting statistics, usage reports, and billing data from Zoom." Under the skills needed, it names one, `zoom-rest-api`, and marks it as primary. She finds the guide at `partner-built/zoom-plugin/skills/general/use-cases/usage-reporting-analytics.md`.